The Didit MCP server screens for AML (anti-money laundering) and fraud risk, according to its listing in the Claude marketplace. Four kinds of subject can be screened: people, companies, wallets and transactions. MCP stands for Model Context Protocol, and the listing presents the server as Claude's natural-language access to Didit's identity and fraud stack.